A privacy program manager learns that a feature built for one market will also reach customers in another country. He already has a triage result and wonders whether it still holds. The use-case-triage skill in Anthropic's privacy-legal plugin (repository anthropics/claude-for-legal) assumes the jurisdictional scope specified in the user's configuration. It warns that if the processing activity, the controller or the affected data subjects fall under a different jurisdiction, its classification may not apply as written. The reason it gives is that privacy rules, assessment triggers and lawful bases vary materially by jurisdiction, for example GDPR versus state consumer privacy laws versus sectoral rules. He should therefore compare the new customers' jurisdiction with the scope in his configuration before relying on the earlier classification.